In the Linked billing beta, the *operator service account* is the identity under which a developer's back end sends its customers' Claude API requests. It belongs to the developer's OAuth app, lives in the developer's Claude organization, and is not a human user. No other account is able to bill linked customers. A customer's own OAuth access token is treated as this account, with one limit: a request that uses the token can bill that customer only.